The opaque `page` token, used in place of `after_id` and `before_id`, drives pagination on these Claude Platform Compliance API resources:

- organizations, users, roles, and role permissions
- groups and group members
- projects and project attachments
- local and remote sessions, and session messages

A malformed token on any of them returns a 400 `invalid_request_error`, the same status and type that a malformed `after_id` or `before_id` gets. The message text is specific to the endpoint.